**My organization: the value that confirms a Console save**

**My organization** is what **Case review by** should read after you save a workspace with an Enterprise Frontier Safeguards (EFS, beta) Google Cloud Storage bucket in the Claude Console. Look for it in the workspace's side panel on the Workspaces page. Any other value means you should open the workspace on the Data retention page and click **Save** again, even without changes. If that isn't possible, or the value stays different, contact your Anthropic account team before sending real traffic.